The asset-comps writing style guide, `asset-comps/references/04-writing-style.md` in Anthropic's anthropics/life-sciences repository, tells Claude to use inline markdown links for all factual claims. The words of the claim become the link text and the address of the supporting document becomes the target:

```markdown
[descriptive claim text](source_url)
```

One of the guide's examples links a drug's responder rate versus placebo to its PubMed record, where PMID is the PubMed ID:

```markdown
[Drug] achieved [X% responder rate vs Y% on placebo](https://pubmed.ncbi.nlm.nih.gov/<PMID>/)
```